One educator may find that AI transforms how students are assessed but leaves the curriculum steady. Another may see teaching methods evolve even though the core content does not change. Both patterns are possible because AI disrupts curriculum, pedagogy, and assessment unevenly. Claude Academy's teaching AI Fluency course makes this point about non-uniform disruption in the lesson called "AI's impact and your discipline".